Back pay owed under the FLSA is doubled by default in the calculations of the wage-hour-qa skill (employment-legal plugin, Anthropic's claude-for-legal repository), through liquidated damages equal to the unpaid amount under 29 U.S.C. §216(b). An employer escapes them only by satisfying the court, under 29 U.S.C. §260, that the violation was in good faith and based on reasonable grounds to believe no violation occurred. The burden of that showing rests on the employer, which is why the skill starts from the assumption that the damages apply.